Late on a Sunday, a first-year math teacher asks AI for a fractions worksheet. The text stops scrolling, the page looks complete, and he is about to send it to the copier and cross the job off his list.

AI Fluency for K-12 Educators, a course on Claude Academy, speaks to this moment in its lesson "Tying it all together." The educator belongs in the loop, and the work is not "done" when the AI finishes. In the course's 4D workflow (Delegation, Description, Discernment, Diligence), he still evaluates what came back and takes full ownership of the final version. In practice he asks what the worksheet got right and what is wrong, thin, or missing. He decides what to keep, change, or throw out, and he adds what only he can provide, such as the mistakes his class made on Friday.